Picking up yesterday's work in Claude Code means knowing which files changed, what was decided and where things stopped. One marketplace plugin says that it supplies those three things to Claude with no manual effort: sessions are captured automatically, Claude Haiku compresses them into tiered daily logs, and the context is loaded again once a new session begins. That plugin is Remember.